An event coordinator complains that the Windows app Oleksandr wrote will not dial speakers in ten minutes early, and that some other calls never go out either.

Three phone error codes in the Zoom Windows Meeting SDK mean that a call was blocked, and each has its own reason. The Zoom plugin's troubleshooting guide for v6.7.2.26830 describes them this way. Code 6, `PhoneFailedReason_Block_No_Host`, means the call-out was blocked before the host joined. Code 7, `PhoneFailedReason_Block_High_Rate`, means the call was blocked due to high cost. Code 8, `PhoneFailedReason_Block_Too_Frequent`, means it was blocked due to high frequency.

Early dialing with no host present matches code 6. For the remaining failures, Oleksandr can log the code: a 7 points to cost, despite the word "Rate" in its name, and an 8 points to how often calls were placed.